**Format verbs for an agent version and its date**

*Terse one: listing Claude Managed Agents versions with the Anthropic Go SDK. Is the version a string like "v2"? Which verbs do I give `Printf` for it and for the update date?*

It's an integer, so use `%d` for `Version`. The other field, `UpdatedAt`, is a timestamp recording when that version was last updated. Turn it into text with `.Format(time.RFC3339)` and print the result with `%s`. Apply this to every item that `client.Beta.Agents.Versions.ListAutoPaging` yields, and import Go's `time` package for the layout constant:

```go
iter := client.Beta.Agents.Versions.ListAutoPaging(ctx, agent.ID, anthropic.BetaAgentVersionListParams{})
for iter.Next() {
    version := iter.Current()
    fmt.Printf("Version %d: %s\n", version.Version, version.UpdatedAt.Format(time.RFC3339))
}
if err := iter.Err(); err != nil {
    panic(err)
}
```